**Q: A container has both Workload Identity Federation variables and an active profile on disk. Which one does an Anthropic SDK use, and does the SDK version matter?**

Version decides it. Current Anthropic SDKs follow the credential order of the `ant` CLI without its platform steps (Google Cloud, AWS, Microsoft Foundry, Amazon Bedrock), so federation is tried before the active profile. Three older lines reverse those two steps and try the active profile first: Python before 2.0, TypeScript before 1.0 and PHP before 1.0. The TypeScript SDK before 1.0 also tries a `default` profile ahead of federation. Upgrading across one of those version boundaries can change which credential that container uses. In every case, `ANTHROPIC_API_KEY` and then `ANTHROPIC_AUTH_TOKEN` are checked earlier than either source.